**Writing my first HTTP call to the Claude Compliance API. URL, method, headers for the activity log?**

The activity log is called the Activity Feed. Send a GET to `https://api.anthropic.com/v1/compliance/activities`, put the key in `x-api-key`, and add `anthropic-version: 2026-10-21`:

```bash
curl --fail-with-body -sS -G \
  "https://api.anthropic.com/v1/compliance/activities" \
  -H "x-api-key: $ANTHROPIC_COMPLIANCE_ACCESS_KEY" \
  -H "anthropic-version: 2026-10-21" \
  --data-urlencode "limit=5000"
```

Either a Compliance Access Key or an Admin API key works, as long as it carries the `read:compliance_activities` scope. The Compliance API also has to be enabled for your organization. If you are on Claude Models on Google Cloud (Anthropic managed) or Claude Platform on AWS, look up the base URL and credentials for that platform before reusing this command.